**Minimum Claude Code versions for subagent messages in `stream-json`**

Version minimums decide which subagent messages appear in `claude -p --output-format stream-json` output. A forked skill is one that runs in a subagent.

- **v2.1.86**: `tool_use` and `tool_result` blocks of a forked skill Claude starts with the Skill tool from the main conversation.
- **v2.1.265**: that same skill's first `user` message and its text and thinking blocks.
- **v2.1.275**: messages of subagents a forked skill spawns, and of forked skills started inside a subagent or another forked skill.
- **v2.1.287**: messages of a forked skill started by passing `/<skill-name>` as the prompt.